# LTM P/E and NTM P/E compared in the earnings-preview-beta template

The report template for the earnings-preview-beta skill, part of S&P Global's partner-built plugin in anthropics/financial-services, documents two price-to-earnings (P/E) multiples in the Valuation group of its appendix. LTM means last twelve months and NTM means next twelve months. EPS is earnings per share.

**What they share.** Both multiples put the current stock price in the numerator. That price comes from S&P Capital IQ, as does the market capitalization listed beside it:

```
get_prices_from_identifiers(identifier='[TICKER]', periodicity='day')
get_capitalization_from_identifiers(identifier='[TICKER]', capitalization='market_cap')
```

**Where they differ.** The denominators are built from different numbers.

| | LTM P/E | NTM P/E |
|---|---|---|
| Denominator | Q1 + Q2 + Q3 + Q4 EPS | NTM EPS, the sum of the next 4 quarterly consensus mean EPS estimates |
| Source label | S&P Capital IQ (calculated) | S&P Capital IQ, with the estimates call shown |
| Inputs | Each linked to its own appendix reference | Each linked to an appendix reference |

The forward estimates for the NTM multiple are retrieved with this call, in which `num_periods_forward=4` corresponds to the four quarters being summed:

```
get_consensus_estimates_from_identifiers(identifier='[TICKER]', period_type='quarterly', num_periods_forward=4)
```

In the template's LTM example row, the price links to `#ref-20` and the four quarterly EPS figures link to `#ref-8`, `#ref-9`, `#ref-10` and `#ref-11`, so a reader can check all five inputs separately. The NTM example row adds the estimates labeled Q4'25E, Q1'26E, Q2'26E and Q3'26E. Both values are displayed in the format `[XX.X]x`.